**I'm an Organization Admin, so where is "Encryption keys"?**

*Setting up Enterprise Frontier Safeguards (EFS) in the Claude Console. I have the role but see no **Encryption keys**. The **Programs** page lacks **Configure** as well.*

The Organization Admin role is one of two checks for **Encryption keys**. The other is on the **Data retention** page, where **Organization** has to be selected. If the control is still missing a day after you got access to EFS, ask your Anthropic account team or [contact support](https://support.claude.com/en/articles/9015913-how-to-get-support).

A missing **Configure** control on the **Programs** page calls for a separate check: confirm your access to EFS. That is worth doing first here, since the one-day wait counts from when you got that access.